# Catching up on Slack with Claude Tag

Claude Tag summarizes Slack threads and channels on demand. Its catch-up use case covers three needs: a one-off recap when you have fallen behind, a scheduled rollup of open threads each morning, and a view of what is waiting on you.

A catch-up prompt is an ordinary Slack message that mentions `@Claude`. You can paste it in any channel that Claude is in. Claude then reads the history of the channel or thread, posts its progress in that thread, and delivers the finished recap in the same thread.

Every catch-up prompt produces the same kind of result, which is a summary of what people said. The wording of the prompt controls the timing. A message such as `@Claude catch me up on this channel since Monday.` returns one summary, while a message that names a recurring morning schedule returns a summary every morning.

Catching up requires no connections, because Slack history is the only material that Claude works from for this use case. If you want to confirm what Claude can reach from a particular channel, ask it there:

```text
@Claude what can you access from this channel?
```

When the answer shows that the channel is missing a connection, an admin is the person who can add it. A recap of the conversation does not have to wait for that step.